The API and the Agent SDK are the two routes Anthropic names for embedding Claude into a legal platform or product. On the Claude for legal teams page (claude.com/solutions/legal), the Platform entry lists three kinds of system that Claude can be brought into by these routes: contract lifecycle management systems, matter management systems, and e-discovery systems.